**Q: I want to call my Linked billing app "Claude Analytics – Official Anthropic Integration". Any problem with that?**

Two problems. An OAuth app for Linked billing (the Claude API beta in which customers pay for usage through their own Claude organization) can't have a name that begins with "Claude" or "Anthropic", or with something made to resemble them. The word "official" also can't sit next to either word. Your proposal breaks both rules.

Customers read this name at the moment they approve, so lead with your product's own name. Mentioning Claude later in the name is fine: "Example Analytics for Claude" shows the pattern. You enter the name in the Claude Console when creating the app.